**Q: Someone moved to another team and shouldn't be in our private Claude project anymore. How do we take them off, and who is allowed to do it?**

Any project member with "Can edit" permission can remove them. In a classic project on a Team or Enterprise plan, the steps are:

1. Open the project's "Share" menu.
2. Click the role shown to the right of the person's name.
3. Select "Remove access."

Once removed, that person can no longer get into the project or its content. If you only hold "Can view" permission, ask a member who has "Can edit" to make the change.